# Removing One Version of a Skill in the Claude API

A skill in the Claude API can have versions, and the Delete Skill Version endpoint, which belongs to the beta API, removes one of them. The request uses the HTTP `DELETE` method on a path that names both the skill and the version:

```
DELETE /v1/skills/{skill_id}/versions/{version}
```

Both placeholders are path parameters, meaning values written into the URL itself, and both are strings. The first, `skill_id`, is the unique identifier for the skill. The format and length of these IDs may change over time, so code that handles them should store and pass them along as received, without assuming a fixed shape.

The second, `version`, selects the version to delete. Ordinarily it holds the version ID. One exception applies: a request that carries the `skills-2025-10-02` beta header addresses versions by their Unix epoch timestamp, such as "1759178010641129". The meaning of the last path segment therefore depends on whether that beta header is present.

A successful call returns a `BetaDeletedSkillVersion` object. The example 200 response, shown with placeholder values for the two IDs, has three fields:

```json
{
  "id": "id",
  "skill_version_id": "skill_version_id",
  "type": "skill_version_deleted"
}
```

The fields are `id`, `skill_version_id` and `type`, and in this response `type` has the value `skill_version_deleted`.